# Help desk runbook: the first check for each Claude for Outlook connection path

When a ticket reports that Claude for Outlook is failing on a third-party platform, identify the connection path before changing anything. Ask the user to select Copy error details next to the error and send the text, which includes the HTTP `status`, the `model` ID that Outlook sent, and the provider's `Raw error`.

**LLM gateway, `gateway_api_format: anthropic`.** Start with `GET /v1/models`, the request through which the gateway reports its models. A failure there takes priority over model naming and permissions, since the add-in's sign-in ends in an error until the endpoint works.

**Foundry direct.** Open the Microsoft Foundry resource that the add-in calls and read the deployment names. Outlook needs a supported model deployed under its default deployment name. Look for at least one of `claude-opus-4-7`, `claude-opus-4-8`, `claude-opus-5`, `claude-opus-5-5`, `claude-sonnet-5`, or `claude-sonnet-5-5`. If none is there, deploy a supported model and leave the default name in place.

**Bedrock direct or Vertex AI direct.** Ask whether the user has tried the other models in the model menu. If all of them fail, check the account or project that serves the requests and confirm that one or more of the menu's models is enabled there. Have the user choose that model.

**LLM gateway, `gateway_api_format: bedrock` or `vertex`.** Run the same check on the account or project behind the gateway, and add one more: the gateway must route the ID of the enabled model. Once both are confirmed, the user picks that model in the menu.